**Order of appended file and inline text in a Claude Code system prompt**

File contents go ahead of inline text when both are appended to Claude Code's default system prompt, with a blank line between them. That holds whichever flag you type first. In the command below, the inline flag leads:

```bash
claude -p --append-system-prompt "Always reply in French" --append-system-prompt-file ./style.md "Summarize README.md"
```

The prompt Claude receives still runs in this sequence: default prompt, `style.md`, blank line, `Always reply in French`. Using `--append-system-prompt` and `--append-system-prompt-file` together needs Claude Code v2.1.283 or later.